Two errors appeared when a car-rental quoting service moved to Claude Opus 5.6. One came from the setting that asks for quicker responses. The other came from the definition of the reply format, where an optional discount field was marked as allowed to be empty.

Both are 400s on Claude Opus 5.6 and Claude Sonnet 5.6. The first is `speed: "fast"`, which is rejected unless the Fast Mode page lists it for the platform in use. The developer checks that page and removes the parameter if the platform isn't listed.

The second is the schema. A structured-output schema or strict-tool schema on these two models returns a 400 if it contains a keyword that isn't part of JSON Schema, and `nullable` is one such keyword. The developer rewrites the discount field using only JSON Schema keywords.